# Design note: serving an account-specific skill from an MCP server to Claude Code

**Context.** A project-tracking vendor publishes a Claude Code plugin and a Model Context Protocol (MCP) server. It has two skills: a general guide to writing tickets and a triage skill that differs by the role on the user's account.

**Placement.** The ticket guide is the same for everyone, so it goes in the plugin. Customers who connect to the server must also have the plugin to get it. The triage skill depends on the account with the vendor's service, which is the case for serving it from the server; organization and settings are other examples of such dependence.

**File listing.** Following the MCP Skills extension, the server lists each file of the triage skill together with its SHA-256 digest, with no file left out.

**Protocol and transport.** The server supports MCP revision 2026-07-28 or later, over HTTP or stdio. These are the points to confirm when a customer reports no **Protocol** row on the server's `/mcp` page. For stdio setups that take over 3 seconds to start, customers should replace `npx` in the command with the installed program and select **Reconnect**.

**Support expectations for the connector.** Two scan messages lead customers to the provider:

* `scan of this skill has no result yet`: customers retry after a minute and again after 15 minutes. If it persists, the vendor checks for causes such as an unsupported `.zip` archive.
* `scan stopped this version`: customers tell the provider directly.